**Q: I've maintained UI libraries for years, and every team has its own idea of what a finished component specifies. What does the design-system skill in Anthropic's Design plugin expect a component to define?**

The design-system skill describes a component as a reusable UI element with five things defined. Variants come first, and it lists primary, secondary and ghost. For states it names default, hover, active, disabled, loading and error. Sizes are given as sm, md and lg. Behavior covers interactions and animations. The fifth item is accessibility, which it breaks into ARIA and keyboard. The skill is part of the Design plugin in Anthropic's knowledge-work-plugins GitHub repository, where it is used to audit, document or extend a design system.